**Q: A colleague mentioned "Claude Models on Google Cloud (Google managed)" in a planning meeting. I assumed anything with Claude in the name was run by Anthropic. Who actually operates it, and how would I call it?**

**A:** Google operates it. Claude Models on Google Cloud (Google managed) is part of Google Cloud's Agent Platform, which is what the "Google managed" label refers to. It is one of two offerings for using Claude on Google Cloud, so confirm that this is the one your project uses before you follow any setup steps.

You have two ways to call Claude on it. One is the Anthropic SDK, through a dedicated client such as `AnthropicVertex` in Python. The other is cURL, where you send HTTP requests to an Agent Platform endpoint yourself.